**Worked example: reading the Apollo graph after resolution**

The Claude Cookbook knowledge graph guide, published March 23, 2026, builds a graph in Python from six Wikipedia summaries about the Apollo program. `claude-haiku-5-5` extracted the entities, and `claude-sonnet-5-5` clustered the names of each entity type into canonical entities. The run reported 23 unique names reduced to 21.

**Step 1: inspect the merges.** Two occurred. "Apollo" joined "Apollo program", and "Edwin Aldrin" joined "Buzz Aldrin". The Aldrin pair is the kind of alias on which string similarity (edit distance or token Jaccard, plus blocking rules) fails, although that approach handles typos. This is the reason for clustering with Claude.

**Step 2: look for over-merging.** A resolver can fold a specific item into a broader one when their descriptions overlap, which lowers precision. "Gemini 12" and "Project Gemini" are a likely pair, and in this run they stayed separate. Check for the opposite fault too, a name dropped from all clusters, since that removes a node.

**Step 3: count components.** With the NetworkX graph `G`, `nx.number_weakly_connected_components(G)` returned 1 for 21 nodes and 44 edges. A single component means that resolution worked. Separate islands would have suggested variants left unmerged.

**Step 4: plot it.**

```python
node_colors = [COLOR[G.nodes[n]["type"]] for n in G.nodes]
node_sizes = [300 + 200 * G.degree(n) for n in G.nodes]
```

`COLOR` maps each entity type to a color. Size grows with degree, so Apollo 11 (degree 12) and Apollo program (degree 11) stand out as hubs. Mostly one color would mean a narrow corpus, whereas a mix means the extractor found people, places and things.